The infringement-triage skill is part of the ip-legal plugin, also called the IP Counsel Plugin, in Anthropic's claude-for-legal GitHub repository. It triages possible infringement across four kinds of intellectual property: trademark, copyright, patent and trade secret. Its product is a flag list that sets out the factors cutting each way, and it does not issue a finding. The skill is intended for assessing whether someone is infringing your IP or whether you might be infringing theirs, for the moment a knockoff or copycat surfaces, and for deciding whether a matter is worth pursuing and how.